# Admin access in a Claude apps gateway

A Claude apps gateway is configured by one YAML file, conventionally `gateway.yaml`, and its `admin` section is optional. Adding the section does two things. It enables the `/v1/organizations/spend_limits` endpoint, which mirrors Anthropic's public Admin API, and it turns on per-developer spend enforcement on `/v1/messages`.

Three optional fields decide who may call the admin endpoints.

**`write_keys`** is an array of `{id, key}` entries. A request whose `x-api-key` header matches one of these keys can list, set, and delete spend limits. Key values must be at least 32 characters long, and every `id` must be unique across `write_keys` and `read_keys` together.

**`read_keys`** has the same `{id, key}` shape but grants read-only access. Such a key reaches every `GET` endpoint, which includes listing caps, fetching one cap by its ID, and reading `/effective` and `/audit`.

**`admin_groups`** lists group names from your identity provider (IdP). When the `groups` claim of a person's normal gateway JWT includes one of those names, that person has full admin access, read and write, with no API key. The audit log records these actions as `oidc:<sub>`. An empty entry in this list stops the gateway at boot.

```yaml
admin:
  write_keys:
    - { id: terraform, key: "${GATEWAY_ADMIN_WRITE_KEY_TF}" }
  read_keys:
    - { id: reporting, key: "${GATEWAY_ADMIN_READ_KEY}" }
  admin_groups: [platform-finops]
```

The intended split follows the kind of caller. Machines use API keys, and human admins go through `admin_groups`. In this configuration, Terraform can change caps, the reporting job can only read them, and members of `platform-finops` manage limits with the JWT they already hold from signing in. The `${VAR}` references are resolved from environment variables at boot, and boot fails if one is undefined.